**Handover letter: finishing the Claude Opus 5.6 port of the data-cleanup agent**

Priya,

You are taking over the agent that cleans spreadsheet exports through the Messages API. It still runs on Claude Opus 4.6 in production. My branch points at `claude-opus-5-6`, and these items remain open.

First, the status lines. Our code forces the model to emit status messages during long jobs. For code written for Claude Opus 4.6, 4.5 or 4.1, the migration step is to replace forced status messages with progress updates.

Second, the reviewer handoff. After tool results come back, we send a system message containing the reviewer's decision. On Claude Opus 5.6, a decision or handoff note sent that way should have an introductory line. That would be true whatever model we had used before.

Third, tuning. Claude Opus 5.6 rejects thinking budgets, so I replaced ours with an effort level, but I have only tried one. Please test several, and set the one you choose explicitly. Revisit the output token limit at the same time. Testing effort levels and revisiting that limit are both on the checklist for all starting models.

Fourth, an optional experiment. Task budgets are suggested for agentic work when the move starts from Claude Opus 4.8, 4.7, 4.6, 4.5 or 4.1, which includes us. The feature is in beta, so say so in your write-up if we adopt it.

Daniel